"Score fit" is step four of List Mode in the Common Room plugin's prospect skill. Claude is told to rate each row of the seller's list as Strong, Possible, Poor or Unknown. The rating is made against the seller's criteria or against the ICP from the company context, meaning who the user's company sells to. Each score names the one or two fields that decided it. The skill adds: "Never score from a company name alone."